`state` on a Claude API telemetry destination (beta) says whether the destination receives deliveries, and its `type` is `enabled` or `disabled`. While it is disabled, the API delivers nothing to the OpenTelemetry collector, and the spans produced in that period are not delivered afterwards. A disabled state includes a read-only `reason`: `caller` when an update set `state` to `disabled`, or `sustained_failure`, `invalid_address` or `redirect` when the API disabled it.

```json
{"state": {"type": "disabled", "reason": {"type": "caller"}}}
```